**Decision guide: connecting to Redshift through the Data API**

The redshift-api skill in Anthropic's claude-tag-plugins repository documents the connection fields of the Amazon Redshift Data API. Four questions settle what a request should contain.

**Is the target a provisioned cluster or Serverless?** Use `ClusterIdentifier` for a provisioned cluster and `WorkgroupName` for Serverless. An action that connects to the database accepts exactly one target, and sending both returns `ValidationException`. The `ExecuteStatement` response mirrors the choice by returning only the identifier that was used to connect.

**Which auth method fits that target?** One method is allowed per request.

| Target | `DbUser` | `SecretArn` |
|---|---|---|
| `ClusterIdentifier` | Allowed, with temporary credentials via `GetClusterCredentials` | Allowed |
| `WorkgroupName` (IAM auth) | Returns `ValidationException` | Optional |

A provisioned cluster is paired with one of the two fields. `SecretArn` points to a Secrets Manager secret containing `{username,password}`, and it is the one of the two that works with either target.

**Which database does the call connect through?** `Database` is required for both targets.

**Do later calls need state from this one?** If they need its temp tables or `SET` state, include `SessionKeepAliveSeconds` in `ExecuteStatement` with a value in the range 0–86400. This opens a reusable session, and the response carries a `SessionId`. Passing that `SessionId` on later calls runs them in the same session.

A provisioned-cluster request that opens a session looks like this:

```json
{
  "ClusterIdentifier": "my-cluster", "Database": "dev", "DbUser": "me",
  "Sql": "CREATE TEMP TABLE tmp AS SELECT 1",
  "SessionKeepAliveSeconds": 300
}
```